Metering and invoicing of Claude Consumption Units (CCUs), the usage unit for Claude in Microsoft Foundry, run on different schedules. Metering is hourly. Invoicing is monthly and in arrears, meaning the invoice follows the usage that it covers. To monitor and forecast costs associated with Claude usage, use Azure's Cost Management.